A nonprofit's program manager dropped a planned spring fundraiser and moved the effort to a volunteer drive. She has been letting Claude retain her work context, and she wants to see what it has kept and steer it toward the new plan.

Claude's memory feature gathers all its memories in one place, called the memory summary, which users can view and edit. In settings she can see exactly what Claude remembers from her conversations. To change it, she chats with Claude, and she can update the summary this way at any time. Claude adjusts the memories it references based on what a user tells it to focus on or to ignore. She can therefore tell Claude to ignore the fundraiser and focus on the volunteer drive, then check the summary in settings.